A developer building a chess-coaching app wants Claude to remember the analysis it worked through two moves ago. To save space, she has been storing only the visible reply and discarding the rest of each response, so the earlier reasoning never goes back to the model.

The Claude API feature that governs this is preserved thinking. Claude can build on reasoning from earlier turns when the app sends the thinking blocks back, and preserved thinking determines which of those blocks it may use. It applies on Claude models that run the prefix check, a test that the conversation before a block is unchanged.

Her fix is to store each assistant turn in full and return it exactly as the API produced it. She should also budget for it: on models with preserved thinking, such as Claude Opus 5.5, usable blocks stay in context and are billed as input.